**Can a Claude Code mod see the conversation and how full the context is?**

*I'd like my mod to look back over what's been said, including tool use, and check how much context window is used. Where does that live?*

Look in `$.session`, a namespace of the mods API that hooks receive as `$`. Calling `$.session.messages()` gives you the transcript as a list, where each item is `{ role, text, toolUses }`. Calling `$.session.usage()` reports context window use along with plan limits.

```javascript
const transcript = await $.session.messages()
const usage = await $.session.usage()
```

The same namespace also exposes other session details, among them the working directory and the model.